**Q: Tried to switch models in the Claude Code VS Code extension and it refused, complaining about JSON. Should I be picking a different model?**

The error is about your settings file, so that is the thing to fix. The Claude Code VS Code extension words this error in two ways:

```text
Couldn't set the model: Settings file is not valid JSON
Failed to set model: Settings file is not valid JSON
```

Whichever version you see, the remedy is the same. The model couldn't be set because the settings file is broken and its contents aren't valid JSON. Repair the file so that it is valid JSON again, then set the model.